**Q: I thought the Anthropic Python SDK had no way to read or change the instructions on a Claude Tag Bundle. Is that still the case?**

No. Version 2.9.0 of the Anthropic Python SDK, released on 2026-11-16, added Update Bundle, the operation that sets a Claude Tag Bundle's instructions. The same release began returning instructions on the Bundle object, so from 2.9.0 you can both set the instructions and read them back. Creating and renaming Bundles is a separate capability that came later, in version 2.25.0 (2026-12-22). The Claude Tag endpoints themselves were introduced in 2.3.0 (2026-10-23) for Claude Enterprise organizations.